**Import and export in the Zoom Docs API, compared**

The Zoom Docs API groups its operations under tags, and two of them have the same shape. Import and Export each hold two operations: a POST that creates something and a GET that reports its status. Like every Zoom Docs path, theirs begin with `/docs/` and are appended to the base URL `https://api.zoom.us/v2`.

| | Import | Export |
|---|---|---|
| What the POST does | Creates a new file by import | Creates a file export |
| POST path | `/docs/imports` | `/docs/exports` |
| POST operation ID | `Createanewfilebyimport` | `Createafileexport` |
| Status path (GET) | `/docs/imports/{importId}/status` | `/docs/exports/{exportId}/status` |
| Status operation ID | `Getdocsfileimportstatus` | `Getfileexportstatus` |

The status paths differ in their parameter: an import is identified by `{importId}` and an export by `{exportId}`. The operation IDs, the names that the OpenAPI document gives each operation, are not quite parallel either. The import status operation includes the word "docs" (`Getdocsfileimportstatus`), while the export status operation does not (`Getfileexportstatus`).

Written out in full, the two status checks are:

```
GET https://api.zoom.us/v2/docs/imports/{importId}/status
GET https://api.zoom.us/v2/docs/exports/{exportId}/status
```

A third tag relates to the import side. File Uploads contains a single operation, POST `/docs/file_uploads`, with the operation ID `Uploadfilefordocsimportorattachments`. It creates a file upload for docs import or for attachments. Its path uses an underscore between the two words, and it is listed under its own tag rather than under Import.